Claude Opus 4.6, 4.7, 4.8, 5, 5.5 and 5.6, Claude Sonnet 4.6, 5, 5.5 and 5.6, Claude Haiku 5.5, Claude Fable 5, 5.1 and 5.2, and Claude Mythos 5.1 and 5.2 can all summarize older conversation context automatically when used on Amazon Bedrock (bedrock-runtime). The Messages API is the sole API listed for it on that platform, and Managed Agents has no entry. This beta capability is called threshold compaction.